**Memo to a new teammate: prompting and model choice for our Claude stock agent**

Welcome aboard. Our agent follows Anthropic's tutorial on thinking across tool calls, written with the Python SDK against the Claude API. Here is what to know before you change its prompt or its model.

The system prompt is one sentence: "After each tool result, reflect on what it shows and plan your next step before you act." Its purpose is to ask Claude to reflect before taking the next action in the tool loop.

You will see the word "turn" in our logs. A question such as whether product MUG-7 will sell out before a reorder lands takes three API requests in the tutorial's example, yet they add up to a single assistant turn. After the product record comes back, `claude-opus-5-6` reasons that 140 units at 45 a week last about 3 weeks. After the supplier record, it reasons about the 4-week lead time. (That wording is illustrative.) Fresh thinking after each tool result is known as interleaved thinking.

We run `claude-opus-5-6`, the model in the tutorial's code. If you propose a different one, pick it from the supported list. The other Opus IDs are `claude-opus-5-5`, `claude-opus-5`, `claude-opus-4-8`, `claude-opus-4-7`, `claude-opus-4-6` and `claude-opus-4-5-20251101`. For Sonnet, the choices are `claude-sonnet-5-6`, `claude-sonnet-5-5`, `claude-sonnet-5` and `claude-sonnet-4-6`. Haiku has `claude-haiku-5-5` and `claude-haiku-4-5-20251001`. The Fable IDs are `claude-fable-5-2`, `claude-fable-5-1` and `claude-fable-5`, and the Mythos IDs are `claude-mythos-5-2`, `claude-mythos-5-1`, `claude-mythos-5` and `claude-mythos-preview`.